The MuuMuu Domain connector, listed in the Claude marketplace by GMO Pepabo, answers a started domain purchase by returning a secure checkout link. The user then completes the checkout personally on muumuu-domain.com with 3-D Secure. GMO Pepabo states the consequence directly: "no card is charged from the conversation."